The Claude Code Security Reviewer, a GitHub Action in anthropics/claude-code-security-review that runs Opus 5.6 by default, is credited in its README with two further benefits over traditional SAST (static application security testing). "Detailed Explanations" means it provides clear explanations of why something is a vulnerability and how to fix it. "Adaptive Learning" is the README's name for the fact that the tool can be customized with organization-specific security requirements.